Months ago, Priya installed `clangd` for her editor while writing C firmware for a sensor board. Today, right after Claude Code changed a C file in her terminal, a box she never asked for offered to install something.

The box is Claude Code's **LSP plugin recommendation** dialog. LSP is the Language Server Protocol, which code intelligence plugins use to connect Claude Code to a language server for diagnostics and symbol navigation. Claude Code makes the offer when a language server binary is already on the user's `PATH` but the plugin that uses it isn't installed. The dialog can appear after Claude edits a file.

In Priya's case `clangd` is the binary and `clangd-lsp` is the matching plugin. She can select **Yes, install** to have Claude Code add it for her user account, which saves her from running the install command herself.